`basis` is an optional, nullable string on the `role_assignment_granted` activity in the Claude Compliance API feed (`GET /v1/compliance/activities`). It explains why a role was granted automatically rather than by someone sharing the resource, with values such as "meeting_invitee". In other cases the field is absent, for example on a direct share or for the owner of an ordinary new project. Automatic grants recorded before the field existed (September 2026) omit it as well.